`output_format`, the Claude API parameter used for structured outputs during the beta, was relocated on January 29, 2026. Its new path is `output_config.format`, meaning a `format` field inside `output_config`. Structured outputs guarantee that Claude's responses conform to a schema. Developers already using the beta were not cut off on that date: they could continue sending the beta header during the transition period.